**Managing Supabase Through Claude: An Overview**

The Supabase connector is listed in the Claude marketplace with the short description "Manage databases, authentication, and storage." According to its listing, the connector lets a person manage Supabase projects directly through Claude, and it is installed from the listing's "Add to Claude" link.

One part of the listing's description concerns building and configuring a project. With the connector, Claude can execute SQL queries on PostgreSQL databases. It can also design and modify table schemas, a schema being the definition of a database's tables and their columns. Two further abilities reach outside the database itself: deploying serverless edge functions and configuring user authentication.

The other part of the description concerns ongoing development, all of it carried out through natural language commands. Four activities are named:

1. Accessing real-time logs for debugging.
2. Generating TypeScript types for the project's schema.
3. Creating and applying database migrations, which are recorded changes to a database's structure.
4. Managing development branches.

Both parts often touch the same object. A table schema that Claude designs or modifies is also the thing that TypeScript types are generated for, and a migration is a way of applying a structural change to it. A developer using the Supabase connector can therefore ask in ordinary language for a schema change, for the matching types, and for the logs needed to debug a problem.